**Walkthrough: One Session in Zoom's CRM-Sample, Step by Step**

The phone skill of the partner-built Zoom plugin for Claude (in the anthropics/knowledge-work-plugins GitHub repository) extracts a five-step lifecycle from Zoom's CRM sample app, https://github.com/zoom/CRM-Sample. Here it is in order, with the plugin's related observations placed where they apply.

**Before the session.** The app's environment uses four keys, according to the plugin's review: `ZOOM_CLIENT_ID`, `ZOOM_CLIENT_SECRET`, `NEXTAUTH_URL` and `NEXTAUTH_SECRET`.

**Step 1.** The user authenticates with Zoom OAuth.

**Step 2.** The server stores the session state for the access and refresh tokens.

**Step 3.** The UI renders Smart Embed, which appears as an iframe.

**Step 4.** A click-to-call command goes out from the UI, and the UI listens for events.

**Step 5.** The backend fetches call history and contact data to fill the CRM views.

The last step deserves the most care, because it involves call history. The review found the sample still reading responses via `data.call_logs`, a legacy shape, even though the migration docs push toward call history/call element shapes. The plugin's guidance speaks to this directly: apply migration-safe normalizers for call history fields, meaning code that brings those fields into a consistent form across the shape change, and validate each endpoint payload against the current Zoom Phone API docs.

Both recommendations sit under a broader one in the same reference: "Treat sample as architectural reference, not canonical API contract."